# The Official Model Context Protocol SDKs and Their Tiers

The Model Context Protocol (MCP) has two sides that a developer may need to write. An MCP server exposes capabilities, and an MCP client is an application that connects to servers. The MCP project publishes official SDKs, or software development kits, for building both.

Ten programming languages have an official SDK: TypeScript, Python, C#, Go, Rust, Ruby, Swift, Java, PHP and Kotlin. Each of the ten is assigned to a tier, a classification that rests on three criteria:

1. Feature completeness
2. Protocol support
3. Maintenance commitment

The 2026-07-28 edition of the MCP documentation assigns the tiers as follows.

| Tier | SDKs | Count |
| :- | :- | -: |
| Tier 1 | TypeScript, Python, C#, Go, Rust, Ruby, Swift | 7 |
| Tier 2 | Java | 1 |
| Tier 3 | PHP, Kotlin | 2 |

Tier 1 is the largest group, with seven of the ten languages. Java stands alone in Tier 2. PHP and Kotlin share Tier 3, which means that Java and Kotlin sit in different tiers and should be looked up separately.

A quick way to recall the table is to learn the three exceptions. Java is Tier 2, PHP and Kotlin are Tier 3, and every other official MCP SDK in the 2026-07-28 listing is Tier 1. The MCP SDK Tiering System page gives the details of what each tier means.